**Bridging the SPIRE Agent socket and a token file**

SPIRE hands out identity tokens through its Agent socket, while an application set up for Claude API Workload Identity Federation can read its token from a file path. Something has to move the token from one to the other and repeat the step before each expiry. A sidecar can request a JWT-SVID, SPIFFE's signed JWT identity, for the required audience and keep rewriting the file. The utility built for this is spiffe-helper, which operates in daemon mode unless configured otherwise.